Someone who keeps business records in a Campfire ERP, an enterprise resource planning system, and wants to search, analyze, or retrieve them directly in Claude can look to the Claude marketplace. The entry that serves this purpose is named Campfire. It sits at claude.com/marketplace/plugins/campfire and summarizes itself with the line "Search, analyze, and export Campfire data".